**Q: I'd like to try Claude Cowork but have no idea what to give it first. How do I spot a good task?**

Look back over your recent work for something where the value was in the doing, not just the thinking. A few signs point to a strong candidate for Claude Cowork, the desktop app mode for delegating to Claude. The task may have spanned multiple tools. It may have ended in a deliverable that you assembled by hand. Or it may come around every week. A weekly status report built from your email, messages and drive would show all three signs.